When an alert goes off at night, Tomás, a site reliability engineer, spends his first minutes opening logs and hunting for the right runbook. He wonders whether an assistant in the team chat could start that reading before anyone asks it to.

Anthropic described that scenario for its webinar "Claude Tag on-call", scheduled for Oct 15, 2026. Claude Tag is Claude in Slack as a teammate, with people approving every action. In the planned demo, an alert fires in a Slack channel and, without anyone typing a prompt, Claude reads the logs, repos and runbooks, then posts a first read with likely causes. According to the webinar description, a short instruction is what makes Claude act on its own. The session was set to show that instruction, what Claude read, and "where it followed the playbook and where it found its own path."